**What does Thomson Reuters want from Claude models next?**

Anthropic's July 8, 2026 article on Thomson Reuters reported that CTO Joel Hron and his team were eager to push the boundaries with Claude Fable 5 and future Claude models in three areas. The first was longer-horizon work, meaning tasks that an agent carries out over an extended run. The second was better context management, so that a model keeps the thread across many steps and systems. The third was tool calling that the team can count on across the chain of tasks an agent runs. The article noted elsewhere that a single Thomson Reuters agent had access to hundreds of company tools simultaneously, and that Hron's big test for Claude was how well it makes plans and uses those tools correctly.